Install as app, the beta Claude Desktop feature for running artifacts as desktop apps, stops the programs an app started when the user loses access to that app, for example because its owner stops sharing it. The stop isn't immediate and can take up to about 20 minutes. It can take longer while Claude can't check, such as when it's offline, signed out, or using another organization.